After a Claude Enterprise organization adds a User to an RBAC Group through the Claude API, the call hands back an object that represents the group member. The endpoint responsible, Add RBAC Group Member, is a beta endpoint, grouped under organization in the Claude API reference. The returned object's type name carries the beta label as well: it is called `BetaRBACGroupMember`.